# Briefing for Claude Code users: the Holiday 2026 offers

**Which work is covered.** Claude's Holiday 2026 usage promotion halves how fast plan limits fill from December 21, 2026 at 11am PT to January 3, 2027 at 4pm PT. It reaches every place a plan's limits apply, so Claude Code on an eligible plan benefits just as Claude on web, desktop and mobile does. Running Claude Code or Claude through Microsoft Foundry, Google Cloud, Amazon Bedrock or Claude Platform on AWS falls outside the offer, along with the API, usage credits and other credits.

**Changing plans.** A developer who moves between Pro, Max and Ultra keeps the promotion. Moving to a Team plan after December 21, 2026 at 10am PT may forfeit it.

**Inviting a friend.** Qualifying Max and Ultra subscribers receive extra guest passes under the Guest Pass Terms. Each is a week (7 days) of Pro for someone new to paid Claude. Tell the friend that it renews afterward at Pro's regular local price unless they cancel. When the friend goes on to pay for a plan, the giver earns $10 in usage credits that expire a year after receipt.

**Stickers.** The Claude Code holiday letter offers one free sticker pack per person aged 18 or over on Pro, Max, Ultra or Team, including trial users and new subscribers. A separate company, Brilliant, handles ordering and shipping, so your address is entered on its site and under its terms. The last day to order is January 3, 2027. Packs go out while supplies last and only to places Brilliant ships. The offer carries no cash value, is void where prohibited, and can be ended by Anthropic at any time. Your employer's gift rules are yours to follow.